**Will `zra:read:team:admin` let me read everything about teams in Zoom Revenue Accelerator: the team list, members, managers?**

It is listed only for Get Team Detail. The Zoom plugin's granular-scopes reference, in Anthropic's knowledge-work-plugins repository, splits team reads across five OAuth scopes:

- `zra:read:team:admin` for Get Team Detail
- `zra:read:team_list:admin` for List Account Teams
- `zra:read:team_members:admin` for List Team Members
- `zra:read:team_managers:admin` for List Team Managers
- `zra:read:unassigned_team_users:admin` for List Unassigned Team Users

An app that shows the account's teams along with their members and managers would request the list, members and managers scopes separately. Each of the five Zoom Revenue Accelerator read scopes appears only with the `:admin` suffix.